Claude Fable 5.1 and Claude Fable 5 draw on one shared set of Claude API rate limits, and Claude Fable 5.2 has an equal set to itself. RPM, ITPM and OTPM are requests, input tokens and output tokens per minute.

| Usage tier | RPM | ITPM | OTPM |
| --- | --- | --- | --- |
| Start | 4,000 | 500,000 | 100,000 |
| Build | 10,000 | 1,500,000 | 300,000 |
| Scale | 13,000 | 4,000,000 | 800,000 |

Neither set includes Claude Mythos 5.2, Mythos 5.1 or Mythos 5; those three share limits of their own.